**`toolPolicy` priority in Claude Desktop's `managedMcpServers`**

`toolPolicy` is a field within `managedMcpServers`, the Claude Desktop managed configuration key for MCP servers, and it assigns values such as `allow` and `ask` to tools. Release v18.57950.1 (2026-12-08) changed its priority in Chat and Cowork: `allow` for a tool's exact name took priority over a wildcard `ask`, such as `"*"`. The built-in Microsoft 365 connector has a condition. There, an `allow` that names a tool for sending mail, changing events or posting in Teams counts if it comes from device management or the Admin Console.